Engineers use the Usage and Cost API (legacy, for Claude Console organizations) in several ways. It gives precise token counts and usage patterns, so they needn't rely solely on counting tokens in responses. It helps monitor product performance, measure whether system changes improved it, and set up alerting. It also supports rate limit optimization: tuning prompt caching or specific prompts to use allocated capacity efficiently.